`anthropic.BetaManagedAgentsTokenEndpointAuthPostParam` holds the OAuth `ClientSecret` for the token endpoint of an MCP credential in a Claude Managed Agents vault. The Go SDK passes it by pointer as the `OfClientSecretPost` variant of `anthropic.BetaManagedAgentsMCPOAuthRefreshParamsTokenEndpointAuthUnion`. That union is the value of `TokenEndpointAuth`, nested inside the credential's `Refresh` settings, so the secret is not a top-level field of the credential.

```go
TokenEndpointAuth: anthropic.BetaManagedAgentsMCPOAuthRefreshParamsTokenEndpointAuthUnion{
    OfClientSecretPost: &anthropic.BetaManagedAgentsTokenEndpointAuthPostParam{
        ClientSecret: "abc123...",
    },
},
```